**I assumed MCP Events always arrive in the order they happened, but my webhook endpoint got two of them swapped. Is the server misbehaving?**

No, because the ordering promise depends on the delivery mode. The MCP Events extension (`io.modelcontextprotocol/events`, Beta) has three modes. With poll (`events/poll`, where the client asks at an interval) and push (`events/stream`, where the server delivers on a long-lived request), events come in order within a subscription. With webhook (`events/subscribe`, where the server POSTs to your `https` callback URL), ordering is only best-effort.

A webhook receiver therefore shouldn't rely on arrival order. Each occurrence includes a `timestamp` field, and that field is what orders the events.